**Q: If `budget_tokens` is deprecated in the Claude API, should I ban it from our codebase outright, or are there legitimate exceptions?**

Leave room for two exceptions. Extended thinking, meaning `thinking.type: "enabled"` plus `budget_tokens` on the Messages API, is still the right tool when:

1. You need thinking from a model that rejects adaptive thinking.
2. You maintain existing code that already sets a thinking budget and haven't migrated it yet.

The second case is temporary, lasting until you can migrate. Everything else should use adaptive thinking, including any model that accepts both modes, with the effort setting controlling depth and cost. Neither exception applies to Claude 4.7 and later models, which answer an extended thinking request with a 400 error.